Claude.ai is presented in Anthropic's October 6, 2025 article "Optimize code performance quickly" as a free web interface that works in any browser and requires no setup. Developers paste in slow functions and receive complexity analysis and optimization recommendations. The article says the pasted code typically ranges from a few lines to entire functions that are causing bottlenecks in an application.